So that no step of a migration gets skipped, the work can be held to a fixed order: assess first, then plan, then transform, and finally validate. This strict four-step sequence is what the marketplace listing for AWS Transform, a Claude plugin for moving codebases to AWS, says each of its transformations follows.